**Sending an MCP tool's image back in the beta Messages API**

To send back an image that came from an MCP tool's result in an earlier response, the Claude Platform's beta Messages API provides a block with `type: "image"`. The image's media type and base64 data go in `source`, typed `BetaBase64ImageSource`. Any transformations the server should apply before the model observes the image are configured through `transformations`, a `BetaImageTransformationsParam` that may be omitted or null. This block is `BetaMCPToolResultImageBlockParam`. Together with `BetaTextBlockParam`, it makes up the union `BetaMCPToolResultContentParam`.

```
BetaMCPToolResultContentParam = BetaTextBlockParam or BetaMCPToolResultImageBlockParam
```